Some processes in a Linux sandbox run without the seccomp filter that blocks Unix socket creation: bwrap's init, the shell wrapper and the socat network helpers. The sandboxed user command must not reach them, and it has no route to them by `ptrace` or by `/proc/N/mem`, because it can neither see nor address them. This protection does not depend on how `kernel.yama.ptrace_scope` is set. Anthropic Sandbox Runtime (srt) achieves it by running the user command in a nested PID namespace.